# The `thinking` parameter as a carrier for `block_binding`

The `thinking` parameter is where `block_binding` lives, so a Claude API request needs it to send `"drop_block"`, the value that drops invalid thinking blocks:

```json
{"thinking": {"type": "adaptive", "block_binding": {"prefix_mismatch_behavior": "drop_block"}}}
```

For requests that had no `thinking` parameter before, including this object has no other effect. Models with preserved thinking, among them `claude-sonnet-5-6` and `claude-opus-5-5`, think adaptively by default. The beta header `thinking-binding-controls-2026-08-01` must accompany it. Requests that turn thinking off are a different case and need their thinking removed by hand.